A line supervisor asks only for yesterday's downtime, yet the answer opens with warnings about machines. The `daily-production-report` skill in the Claude for Manufacturing plugin does this deliberately. The `safety:` lines from its lockout script, `pulse_compute.py`, lead the reply and the page word for word without the prefix, even when the request picks sections.

That script reads files only. So the skill tells Claude to add, above the script's lines, one line for each other machine that a CMMS (maintenance system) connector or a diagnosis in the conversation puts on *The lockout list* or *Down or under repair*. Those lists are in `../morning-plant-pulse/reference/compute-engine.md`. Each added line follows this form:

```
Lock out <machine> before anyone works on it. Precaution, not a finding: <record> on <date> records "<its words>".
```